**Briefing for a product manager: who does what when our app calls Claude**

You asked how responsibility divides among Apple, Anthropic and our own code once the recipe app adopts Claude for Foundation Models, which is currently in beta.

**The package** is written in Swift and lives at `github.com/anthropics/ClaudeForFoundationModels`. Foundation Models is Apple's framework for working with language models, and it defines a protocol called `LanguageModel`. The package makes Claude conform to that protocol as a server-side model. Engineers therefore keep using `LanguageModelSession`, the same API that drives Apple's on-device model, and `respond(to:)`, streaming, guided generation and tool calling all work the same way.

**Our app** decides which model handles a given job. Each session is created with a model, and we hand it either Claude or Apple's on-device model. We could let the on-device model tidy an ingredient list and give Claude the job of planning a month of meals, simply by passing a different model to each session.

**Apple** supplies the framework but takes no part in the traffic. A request to Claude travels from the app directly to the Claude API. Since Apple is outside the request path, it sees neither the prompts nor the responses.

**Anthropic** bills the usage. Charges go to our organization's Anthropic account at standard API pricing, and that account must have either an available credit balance or an active billing method.

For planning, these points combine into one practical fact: the features that our code routes to Claude are the ones that generate usage on the Anthropic account, and that routing is a product decision we make session by session.